**Terse one: cleanup job in Java, Claude Managed Agents. I need to archive an agent and log the timestamp. Builder required?**

No builder is needed. In the Anthropic Java SDK, where Claude Managed Agents lives under `client.beta()`, archiving is a single call whose argument is the agent ID. The object it returns carries the archive time in `archivedAt()`, but that accessor gives you an optional value rather than a bare timestamp, so unwrap it before logging:

```java
var archived = client.beta().agents().archive(agent.id());
System.out.println("Archived at: " + archived.archivedAt().orElseThrow());
```

Here `agent` is the object you got when the agent was created. If your job only has the stored ID, pass that instead. Read the time from `archived`, the response to the archive call.